A product analyst has built her LlamaIndex engines in a Jupyter notebook and wants to ask a question and get the answer as text she can display. She also wonders whether the multi-document engine is called differently from the single-document one.

Both are called the same way in the Claude Cookbook recipe for `SubQuestionQueryEngine` (published March 1, 2024, Python, with Claude Opus 5.5 as the LLM). The query is asynchronous, using `await` with `aquery`, and the answer text is in `response.response`. Below, `lyft_engine` covers one filing and `sub_question_query_engine` covers both:

```python
response = await lyft_engine.aquery(
    "What is the revenue of Lyft in 2021? Answer in millions with page reference"
)
response = await sub_question_query_engine.aquery(
    "Compare revenue growth of Uber and Lyft from 2020 to 2021"
)
print(response.response)
```

In Jupyter only, the recipe first runs `import nest_asyncio` and `nest_asyncio.apply()` to allow nested event loops.